A sales manager named Dele posts in the IT help channel asking for an exception to the standard software list. The systems administrator who owns such requests, Hana, wants two things: she does not want to piece the story together from scattered messages, and she does not want anyone else approving exceptions for her.

Claude Tag handles both concerns. When a request in an IT help channel needs the owner's decision, Claude files one complete ticket in the connected ticket queue, includes the context, and assigns it to the owner. Filing requires that the ticketing tool be connected to that channel with write access. Hana opens a single ticket that explains what Dele asked for. Claude does not approve or reject the exception. The decision stays with Hana as the owner.